# How to Update a Plugin or Mod for Claude Code 2.1.299

These steps are for authors of plugins and mods, which extend Anthropic's agentic coding tool Claude Code through hooks, skills and interface elements. They follow the changes in version 2.1.299.

1. **Replace `bold`.** On a mod's `Text` element, `bold` is deprecated in favor of `weight`. The element also accepts `size`, `mono` and `tabular` now, and `Box` takes named spacing steps from `xs` to `xl`.

2. **Use the richer hook inputs.** A `skill.prompt` hook is now handed the skill's frontmatter, source, plugin name and file path. A mod that needs the transcript's queue records to differ from the prompt as sent can use the new `queue` door on `session.append`.

3. **Account for hooks that cannot respond.** An action that a plugin hook can block is refused, not let through, whenever the hook cannot be handed the action or cannot return its answer. If the tool ran already, Claude Code withholds the result.

4. **Narrow the tools in evals.** To keep a particular built-in tool such as Agent out of eval runs, pass `--disallow-tools` to `claude plugin eval` or set the `disallowed_tools` field on a case.

5. **Restore skills in a compacted session.** Run `/reload-skills` to get skills back after compaction. As of this release, the command says that it re-sends the full skill list to Claude.